A developer prefers not to run browsers himself, so his driver talks to a provider's cloud browser. He then finds that he cannot set firewall rules on it or mount his folder of files to attach.

These limits apply whenever the beta browser toolset (`browser_toolset_20260801`) in the Anthropic TypeScript SDK drives a hosted browser. Egress rules and isolation belong to the provider. His driver, the subclass that controls the browser, should still intercept requests, but a request that interception misses can reach whatever the provider's network can reach.

Uploads change as well. A hosted browser cannot mount his upload roots, the directories from which `file_upload` may take files. The `file_upload` tool accepts both `paths` and `document_ids`, which leaves two options: refuse path uploads and use `document_ids`, or check the paths where the browser actually runs.